Mei inherits a Model Context Protocol (MCP) server and finds a color question built from two side-by-side lists, one of hex codes and one of names. Her JSON Schema reference does not mention the second keyword.

```json
{
  "type": "string",
  "enum": ["#FF0000", "#00FF00", "#0000FF"],
  "enumNames": ["Red", "Green", "Blue"],
  "default": "#00FF00"
}
```

This is the legacy single-select enum with titles for elicitation, MCP's feature for requesting user input. The values sit in `enum` and their display names in `enumNames`, which is non-standard. The `default` holds a value, `#00FF00`, not a name. SEP-1330, created 2025-08-11, marked this form as legacy while still supporting it, and pointed to `TitledSingleSelectEnumSchema` as the standards-compliant replacement. That proposal is a Final historical record; Mei relies on the current MCP specification for today's requirements.